**Q: I run ads on Spotify and I'm tired of clicking through setup screens. Is there anything for Claude that lets me just describe what I want?**

There is. The Claude plugin marketplace lists a plugin called Spotify Ads API, at claude.com/marketplace/plugins/spotify-ads-api. It is built for managing Spotify advertising in natural language, and its scope covers ad campaigns, audiences, measurement, account access, assets and reporting. It uses OAuth, the authorization method for connecting to an account. In practice you talk to it: through conversation you can create campaigns, ad sets and ads, pull reports, and handle the OAuth step as well.